A service account key on Claude Platform is tied to its service account, not to the person who created it, so it keeps working even if that creator is removed. It stops working in a workspace shortly after the service account itself is removed from that workspace. A personal key follows the same pattern with its user: shortly after the user is removed from a workspace, the key no longer works there.